**Q: How big can a single memory be? I have a 300KB internal style guide that I'd like the agent to keep around.**

That guide won't fit in one memory. In a Claude Managed Agents memory store (public beta, header `agent-memory-2026-07-22`), a memory is one text file addressed by its `path`, and each is limited to 100KB. Many small files are preferred over large ones, so split the guide by topic, with one memory per part. In Python, where `store` is an existing memory store:

```python
client.beta.memory_stores.memories.create(
    store.id,
    path="/formatting_standards.md",
    content="All reports use GAAP formatting. Dates are ISO-8601...",
)
```

Repeat the call with a different `path` for each of the other parts.